**Design note: a local catalogue of Plugin versions**

Our Claude Enterprise organization wants an internal page showing what changed in each version of each Plugin. The data comes from List Plugin Versions in the Claude Plugins API, `GET /v1/organizations/plugins/{plugin_id}/versions`. The design depends on our plan, since Claude Platform (Claude Console) organizations and organizations with HIPAA readiness enabled do not have this API.

*Records.* Each response contains `data`, an array of PluginVersion objects, alongside `next_page`. We store one row per object, keyed on `id` (prefixed `pluginver_`) and grouped by `plugin_id`. Following the documented example response, the flat columns are `type` ("plugin_version"), `display_name`, `description`, `manifest_version` (such as "1.2.0"), `release_notes`, `reach` (such as "contained") and `created_at`.

*Nested values.* Three fields in that example need their own handling:

- `components` is an array, so it gets a child table with `name`, `description` and `type`; the example entry has type "skill".
- `content_scan` becomes three columns: `status`, `assessment` and `reason`, seen as "completed", "warn" and "credential_exposure".
- `created_by` becomes `type`, `user_id` and `email_address`, with "user_actor" as the example type.

The quoted values are examples, so these columns are plain strings and not closed lists.

*Refresh.* Results are sorted newest first, so a refresh starts at the first page and stops once it meets an `id` already stored.

*Request budget.* The organization in which our key was created has 300 requests per minute, shared across all Plugins API `GET` and validation requests. The refresh job is throttled so that other tools keep part of that allowance.